Sofia, a university's Entra administrator, has traced staff failures with Claude's Microsoft 365 connector to a rule permitting only campus addresses. For a location or sign-in frequency Conditional Access policy (never device compliance), she can exclude Anthropic's IP ranges, lifting it for all members' connector activity:

1. In the Microsoft Entra admin center, under Conditional Access > Named locations, create an IP range location with every current IPv4 range, in full, from Anthropic's Outbound IP addresses list. Add new ranges when Anthropic lists them.
2. Leave **Mark as trusted location** unchecked so other policies using trusted locations aren't affected.
3. In the blocking policy, open Conditions > Locations > Exclude and add the location, keeping existing exclusions for the Claude applications.
4. Save and wait a few minutes.
5. Have an affected member disconnect and reconnect Microsoft 365 in Customize > Connectors.